Object keys in a Claude API structured outputs schema should all be listed by name. Structured outputs make Claude's response follow a schema, sent in `output_config.format` either as JSON Schema or as a type that an SDK converts. A map, dictionary, or record type does not list any keys, so it gives Claude nothing to fill. A contact object, for example, should spell out `name`, `email`, `plan_interest` and `demo_requested` as fields.